A DevOps engineer at a media company is evaluating an AI engineering agent and has two practical questions. Her team tracks tickets in one tool, keeps specs in another, chats in a third and hosts code in a fourth, so will the agent connect to them? And can it run on a laptop as well as in their pipelines? Factory's Claude Marketplace listing answers both. Under "Connect your tools," it names Jira, Notion, Slack and GitHub, plus others. Under "Deploy anywhere," it says Factory can be deployed locally, in the cloud, in CI/CD (continuous integration and delivery) and elsewhere. The connections matter because Factory's Claude-powered agents, called Droids, use context from repositories and connected tools when they work.